**Q: I figured AI Fluency for Scientists would start by having me upload my project files to Claude right away. Is that how it begins?**

No, planning comes first. The opening section of Claude Academy's AI Fluency for Scientists (beta) course, called "Lay the groundwork," asks you to develop a plan before you give an AI your work. That plan covers two questions: how you will collaborate with the AI, and what data you feel comfortable sharing with it. You finish "Lay the groundwork" with an understanding of different approaches to collaborating with AI and your own rules for what you want to share.